# Configuring the token limit warning in Claude Desktop

The token limit warning became configurable in Claude Desktop v4.29.0, released on 2026-10-27, and its value is an integer. Which name an administrator writes depends on how the configuration reaches the device. In JSON, whether a local file or bootstrap remote configuration, the path is `appearance.tokenLimitWarningPercent`, where `<integer>` stands for the value:

```json
{ "appearance": { "tokenLimitWarningPercent": "<integer>" } }
```

For MDM deployment through a plist or the registry, the key is `inferenceTokenWarningPercent`.